**Keep the error path even after a clean count**

An upload form that validates user photos before passing them to Claude might treat a returned token figure as approval. That assumption fails, because the figure is an estimate based on width and height, produced without full processing of the image. The Messages API applies its own request limits at send time and can refuse the photo then. Handle rejections from the Messages call even for images that the Token counting endpoint counted successfully.